**Do we have to sync our directory to use Claude for Government?**

*Q: We're standing up Claude for Government for our agency, and someone told me SCIM is mandatory before anybody can use it. Is that true, and what does it even do?*

It isn't mandatory. Directory sync, also called SCIM provisioning, is optional in Claude for Government. When you connect it, it brings in users and groups from your agency's identity provider. The work after that has two parts. First, you route the synced groups to organizations, which are the units inside your tenant (your agency's deployment) that hold users. Second, you map the groups to seat tiers and roles. A seat tier decides which models a member can use and how much, and a role decides what the member can manage.